`client.beta.organization.rbac_groups.members.remove` is the Python SDK method that removes a member from a Claude Enterprise group through the Admin API. The user ID is its positional argument, and the group ID goes in the `rbac_group_id` keyword. The sibling method `members.add` is arranged the opposite way, with the group ID positional and `user_id` as the keyword.

```python
client = anthropic.Anthropic()

client.beta.organization.rbac_groups.members.remove(
    "user_01AbCdEfGhIjKlMnOpQrSt", rbac_group_id="rbac_group_01UvWxYzAbCdEfGhIjKlMn"
)
client.beta.organization.rbac_groups.members.add(
    "rbac_group_01UvWxYzAbCdEfGhIjKlMn", user_id="user_01AbCdEfGhIjKlMnOpQrSt"
)
```